Players of a tabletop role-playing app chat with a narrator for hours. Most turns are light scene description, but a tangled rules dispute now and then deserves careful reasoning. The developer looks for a switch that turns reasoning on only for disputes.

The narrator runs on Claude Sonnet 5.6, where adaptive thinking is always on, so no such switch exists. The control to use is effort, set as `output_config.effort` in the Messages API. On Claude Sonnet 5.6 it is the main lever for how much the model thinks and what each request costs.

To move between levels partway through a session, the developer uses per-message effort, meaning an `output_config` attached to an individual message. It changes the level and keeps the prompt cache. Per-message effort works only on the platforms that support it, so the developer should check the deployment platform first.